Searching a codebase for outdated Claude API model IDs after November 2026 means looking for four strings, because each affected model has a dated and an undated ID. Two of them began returning errors on all Claude API requests on November 30, 2026: `claude-sonnet-4-5-20250929` and `claude-sonnet-4-5`, the IDs of the retired Claude Sonnet 4.5. The other two, `claude-opus-4-5-20251101` and `claude-opus-4-5`, were given a Claude API retirement date of January 22, 2027. They belong to Claude Opus 4.5, whose deprecation was announced on November 23, 2026.